A warehouse logistics company inherited a thousand long subleases when it bought a competitor, and its operations team has less than $100 approved for a first pass of summaries.

Claude Haiku 5.5, a smaller model, fits that budget according to Anthropic's estimate for 1,000 sublease agreements of 300,000 characters each: about $61.75 USD. Input comes to $54, from 108,000 tokens per agreement at $0.50 per million. Output comes to $7.75, from 3,100 tokens per summary, including thinking, at $2.50 per million.

Those rates are Claude Haiku 5.5's long-prompt prices, which apply here because every prompt exceeds 100,000 tokens. The figure is not a guarantee. Output length changes between documents and between runs, so the real bill might come out differently.